Adding more cache breakpoints won't rescue a Claude API prompt whose volatile content sits in front of its stable content. Any change invalidates whatever follows it, however many blocks are marked. The first thing to fix is the arrangement of the prompt-building path, because a correctly ordered prompt gets most of its prompt caching for free. Ordering outranks the `cache_control` markers that define breakpoints.